An IT manager at an engineering firm knows that staff already tag certain Word files and emails in Microsoft 365 with labels. Now that colleagues use Claude with those apps, she wants Claude to leave the tagged items unread.

Anthropic announced a feature for this on November 18, 2026, as a public beta for Claude Enterprise plans. An organization picks Microsoft Purview sensitivity labels, the labels that Microsoft 365 files and email can carry, and Claude won't read the content of files and email that carry the chosen ones. Anthropic describes the blocking as best-effort, so it is not a guarantee that every such item is stopped. To set it up, an Owner opens Organization settings > Data and privacy > Blocked sensitivity labels in claude.ai, connects a Microsoft tenant, and adds the labels.